**Q: I saw Anthropic wrote something about a healthcare company getting AI to think like a chart reviewer. What was that piece?**

That is "How Carta Healthcare gets AI to reason like a clinical abstractor," which Anthropic published on April 8, 2026. It belongs to a series, new at the time, called "How startups build with Claude," which highlights how hypergrowth organizations are transforming their industries with AI. The article shares engineering lessons from building Lighthouse, Carta Healthcare's platform for clinical data abstraction, the work of turning patient records into data ready for clinical registries. Its main argument is that context engineering, meaning the choice and ordering of the information given to a model, matters as much as model capability when building AI-powered systems at scale.